# The Battlecard: How a Competitor Is Profiled

A competitive battlecard, as defined by the competitive-brief skill in Anthropic's marketing plugin (GitHub repository anthropics/knowledge-work-plugins), is a one-page reference for sales and marketing teams. The skill lays out ten sections: Header, Quick Overview, Their Pitch, Strengths, Weaknesses, Our Differentiators, Objection Handling, Landmines to Set, Landmines to Defuse and Win/Loss Themes. Guidance on maintaining the card follows them. The first five sections describe the competitor, and they are the subject of this passage.

The Header identifies the card. It carries the competitor's name and logo, the date the card was last updated, and the competitive win rate if the team tracks one.

Next comes the Quick Overview, which has four items: a single sentence on what the competitor does, its target customer, a summary of its pricing model, and key recent developments.

Their Pitch presents the competitor's own account of itself. It records how the company describes itself, its primary tagline, and the top 3 differentiators that it claims.

The Strengths section has an instruction in its title: "Be Honest". It states where the competitor genuinely competes well, what customers like about it according to reviews, and the features or capabilities on which it leads.

Weaknesses closes the profile. Like Strengths, it draws on reviews, in this case for consistent customer complaints. It also lists technical limitations, gaps in the competitor's offering, and areas where customers report dissatisfaction.